A designer reviewing a printed-looking, light-background report from the Claude for Manufacturing plugin wants to confirm that its text, background, borders and highlight colors match the intended values.

The plugin's artifact style sets these as design tokens, CSS custom properties on `:root`. The light-mode values are:

```css
:root {
  --ink: #1A1D21;          /* primary text, graphite */
  --paper: #F2F3F5;        /* page background, cool grey */
  --paper-raised: #FFFFFF; /* card surfaces sitting on --paper */
  --line: #D6D9DD;         /* hairline borders and rules */
  --accent: #1F5C8B;       /* primary accent, drawing blue */
  --accent-soft: #E4EDF4;  /* accent tint for pills and highlights */
}
```

Primary text is graphite on a cool grey page, cards are white, and borders are hairline rules in `--line`. The primary accent is a drawing blue, with a paler tint for pills and highlights. Components never carry a literal hex value, so the designer can check these definitions in one place.